While tidying up her museum's Claude Enterprise organization, an administrator drafts a list of roles to rename or remove. She wants to know in advance which ones are out of her hands, so that she doesn't promise changes that she can't deliver.

She can check with List RBAC Roles (`GET /v1/organizations/rbac_roles`), a beta Claude API endpoint that lists role-based access control roles and is available to Claude Enterprise organizations only. Each role has a `source` object, and the value to look for is:

```json
"source": {
  "type": "built_in"
}
```

A role with `source.type` of `"built_in"` is provisioned by Anthropic, and the organization's administrators cannot change or delete it. She strikes those roles from her list. For the rest she checks the value itself, since types beyond `built_in` and `custom` may be added.